**Q: `ant beta:sessions connect` is for a person at a terminal and not for scripts, correct?**

Correct. The command needs an interactive terminal, so scripts keep using the event stream or polling calls of the Claude Managed Agents API. For a person, it follows a run live in their own terminal, where they can also send messages and answer tool confirmations:

```bash
ant beta:sessions connect $SESSION_ID
```

It requires version 1.32.0 or later of the `ant` CLI. Adding `--web` opens the Console session viewer locally instead. The terminal needs the same API key exported, or an `ant auth login` into the workspace that the key belongs to.